Reusing a key that a team already holds for one workspace will not work for reading Claude Code productivity metrics, because single-workspace scope rules it out. Three alternatives exist. One is an organization-scoped personal or service account key, which has the permissions of its user or service account. Another is an access token whose scope is `org:admin`. The last is a Console Admin API key. Those are the credentials for authenticating to the Claude Code Analytics API.